Pub-quiz nights run on a trivia-host bot that normally uses Claude Opus 5.5. Now and then a refusal triggers a fallback to another model, and during busy hours another provider's model answers a round. The developer planned to restart the chat whenever this happens.

No restart is needed. Under preserved thinking, which governs whether Claude can use thinking blocks sent back from earlier turns, a switch that your code didn't make is handled by continuing to send the whole conversation. That covers a router, a fallback after a refusal, a server-side fallback and a turn taken by another provider's model.

Two cautions apply. A turn that contains a `fallback` block has its own rule about which blocks to leave out when sending it back. And any switch can land on a model that doesn't accept system messages, so the bot has to be ready for that case.